A `POST` to `/v1/organizations/workspaces/{workspace_id}/rate_limits/{rate_limit_id}` handles both setting and clearing overrides, meaning a workspace's own values in place of its organization's limits. It belongs to Claude's Rate Limits API, requires Admin API credentials, and acts on a single rate limit group. The body carries a `limits` array with one or more `{type, value}` entries, each naming a different limiter type:

```json
{
  "limits": [
    { "type": "requests_per_minute", "value": 1500 },
    { "type": "output_tokens_per_minute", "value": null }
  ]
}
```

Claude Platform on AWS doesn't support this call.